**Q: I figured any credential in a Claude Tag Bundle could be edited from a script. A colleague says some have to be edited somewhere else. How do I know which?**

Your colleague is right. The Claude Tag Bundle credential object includes a boolean field named `read_only`. A credential whose `read_only` is true is changed in claude.ai instead of through Update Bundle Credential, the beta Claude API endpoint for changing a Bundle's credential. In Anthropic's example response for that endpoint, where a credential is renamed successfully, the field is `false`:

```json
{"read_only": false}
```

The endpoint's error list also includes `credential_read_only`, with HTTP status 400. Error codes appear in the response body as the value of `error.details.error_code`.